`base_model_ref` is an optional field in the model section of the claude-for-manufacturing geometry estimate. It records the prior part's model and the version at which it was opened, and it applies only to path B, where a drawing is applied to a different prior part's model. On every other path it is null, including a path B line that fell back to C2. The base model is never overwritten: the producer reads its version again after the run and stops if it moved.